**Q: I assumed that an account that can't send prompts also can't see which models exist. True?**

No, the two are separate permissions. On Claude Models on Google Cloud (Anthropic managed), `GET /v1/models` needs `models.list`, and `GET /v1/models/{model_id}` needs `models.get`. Both are read-only, and all three predefined roles include them: `roles/claude.viewer`, `roles/claude.user` and `roles/claude.admin`. Sending a prompt through `POST /v1/messages` needs `messages.create`, which only the User and Admin roles hold. An account with Claude Viewer can list the models and look one up by ID, yet it receives an HTTP 403 from Google Cloud if it tries to send a message.